`sandbox.failIfUnavailable` makes Claude Code refuse to start when the Bash sandbox fails its startup check, such as when bubblewrap isn't installed on Linux or WSL2. Set it to `true` in `~/.claude/settings.json`:

```json
{
  "sandbox": {
    "failIfUnavailable": true
  }
}
```

Without this setting, the default after a failed check is that Claude's commands run unsandboxed, with no limits on writes or network connections.